# MCP servers in the Claude Agent SDK

An agent is more useful when it can reach systems outside its own process. The Model Context Protocol (MCP) is an open standard for connecting AI agents to external tools and data sources. An agent built on the Claude Agent SDK can use MCP to query databases, integrate with APIs such as Slack and GitHub, and connect to other services, and the developer writes no custom tool implementations for them.

The tools come from MCP servers, which can run in three places. A server can be a local process, a service reached over HTTP, or code that executes directly inside the SDK application.

There are two ways to tell the SDK about a server. The first is in code, when calling `query()`: TypeScript uses the `mcpServers` option, and Python uses `mcp_servers` on `ClaudeAgentOptions`. The second is a `.mcp.json` file, which the SDK loads through `settingSources`.

This TypeScript program takes the in-code route. It connects over HTTP to the Claude Code documentation server and prints the final answer:

```typescript
import { query } from "@anthropic-ai/claude-agent-sdk";

for await (const message of query({
  prompt: "Use the docs MCP server to explain what hooks are in Claude Code",
  options: {
    mcpServers: {
      "claude-code-docs": {
        type: "http",
        url: "https://code.claude.com/docs/mcp"
      }
    },
    allowedTools: ["mcp__claude-code-docs__*"]
  }
})) {
  if (message.type === "result" && message.subtype === "success") {
    console.log(message.result);
  }
}
```

The key `claude-code-docs` is the server's name, and `type` and `url` describe the connection. The loop ignores every message except a `result` whose `subtype` is `success`. When the program runs, the agent connects to the server, searches for information about hooks, and returns what it found.